**Q: What makes calls from the Anthropic Python SDK show up as traces in our observability platform?**

Registering an OpenTelemetry tracer provider in your application. Once one is registered, the SDK emits a span, OpenTelemetry's record of a single operation, for each request it sends to the Claude API. You can then send those spans to your observability platform.

Don't confuse this with tools that patch `httpx`, such as OpenTelemetry's `HTTPXClientInstrumentor`. The SDK sends requests with `httpx2`, so those tools do not see its requests by default. To use them, call `httpx2.alias_httpx()` once at startup, before anything imports `httpx`.